**Sidebar sections in the Claude Console: menus and overview pages**

A sidebar section in the Claude Console is a group of pages, for example Messages or Agents, introduced with the Console's new navigation. Each section opens its own short menu. Some sections, though not all of them, also have a new overview page. Anthropic described both the menus and the overview pages in its changelog.